For an `origin` hosted on GitHub Enterprise, self-managed GitLab, or any host other than github.com and gitlab.com, Claude Code's `--worktree` flag chooses the fetch path from the form of the reference you pass. A pull request URL uses `pull/`, and a merge request URL uses `merge-requests/`. A number prefixed with `#` uses whichever of the two exists. If both exist and point to different commits, follow the `Cannot use PR/MR #<number>` message.